Pinning `model.inference_geo` to `"us"` on a Claude Managed Agents agent triggers the data residency multiplier. Tokens consumed by sessions that run the agent are then billed at 1.1x the standard rates, so tokens that would normally cost $10 USD cost $11 USD. The Messages API applies this same 1.1x multiplier to US-only inference. Anthropic's Managed Agents rates don't apply on Amazon Bedrock, where AWS bills the usage.